Wanting a credential that "belongs to nobody" seems tidy to a developer launching a hiking-trail description generator. In the Claude Console's key creation form, he is about to leave it unattached to any account.

Choosing **Not linked** for **Linked account** creates a workspace key, a legacy type of Developer API key. It acts as no one, works only in the workspace where it was created, and isn't tied to an owner whose departure would end it.

Claude Platform advises a personal or service account key for new integrations. Both are tied to an identity, so they don't outlive the person or service account that owns them. If only he runs the generator, he links the key to himself. If it runs unattended or is shared, he asks an organization admin for a service account key.